The variant count in the header of the claude-api skill's full eval viewer reveals skipped directories. A variant is one version of the app under evaluation, and its directory must be named `baseline` or `v<N>`. A directory with any other name is skipped silently. So when baseline plus one variant were run and the header reads "1 variant", one directory is misnamed. Rename it to fit the pattern and rebuild the report.